A school counselor named Tom has kept postponing a look at last term's student questionnaire. He assumes that getting a useful chart means writing a long background note about the survey first, and he isn't sure where he would even do the work.

Claude can chart the data in conversation, on web or desktop at claude.ai. The only required context is the CSV file itself. Tom opens a conversation, uploads the questionnaire results and asks what is in them. The first chart then shows him where to dig.

Two optional lines in the prompt shape what comes back. Asking Claude to "flag anything that surprises you" brings a read of the data alongside the chart, and naming the audience affects how much the labels assume. What Claude flags still needs Tom's checking through follow-up questions.